`client.beta.organization.claude_tag` is the Python SDK namespace for the Claude Tag API, the Claude Enterprise beta that manages Claude as a Slack teammate. The client is an `anthropic.Anthropic()` instance. Under the namespace, `slack_workspaces.list()` lists connected workspaces and `slack_channels.create(...)` sets up a channel. The sample below passes no key in code; it reads the Enterprise Admin API key from the `ANTHROPIC_API_KEY` environment variable.

```python
import anthropic

client = anthropic.Anthropic()

workspaces = client.beta.organization.claude_tag.slack_workspaces.list()
for workspace in workspaces:
    print(f"{workspace.id}: {workspace.slack.workspace_id}")
```